**Q: I'm new to Claude Managed Agents on Amazon Bedrock. To list threads, do I pass the agent's ID, or a thread ID, or what? I have several IDs floating around and I'm not sure which one goes in the URL.**

You pass the session ID. List Session Threads, part of the beta Managed Agents API on Bedrock, has exactly one path parameter, `session_id`, a string naming the session whose threads you want. It goes between `sessions` and `threads` in the path: `/anthropic/v1/sessions/{session_id}/threads`.

The prefixes in the documented example response help tell the IDs apart. The session ID there is `sesn_011CZkZAtmR3yMPDzynEDxu7`, while the thread's ID begins with `sthr_` and the agent's begins with `agent_`. Only the session ID belongs in this path.